# The workspace list of a telemetry destination

In the Claude API, a telemetry destination is an organization-level object with an ID of the form `tdst_...`. A destination can carry a workspace list, and the List Telemetry Destination Workspaces endpoint reads that list. The endpoint is in the beta organization section of the Claude API reference, and its route is:

```
GET /v1/organizations/telemetry_destinations/{destination_id}/workspaces
```

The one path parameter, `destination_id`, is a string that holds the destination's `tdst_...` ID. Each call therefore covers a single destination.

A response has two top-level fields. The first, `data`, is an array of `BetaTelemetryDestinationWorkspace` entries for the current page, with the newest entry first. The second, `next_page`, is either a string cursor that points to the following page or null.

Two behaviors affect how the contents of `data` should be read.

First, some destinations have no workspace list. When a destination's `workspaces.type` is `all`, there is no list to return, and the endpoint answers with an empty page. An empty `data` array for such a destination reflects its type. It is not a count of the workspaces in the organization.

Second, archived workspaces are included. A workspace that is on a destination's list shows up in the results whether or not it has been archived, so finding a workspace in `data` does not prove that the workspace is still active.